A Windows desktop engineer named Hana stored her firm's gateway address for Claude Code in the per-user registry (HKCU). Staff who run `/login` still don't see the address. She considers moving it to server-managed settings next.

Neither location works. Claude Code ignores `forceLoginGatewayUrl`, the setting that tells the Cloud gateway sign-in screen where to connect, in HKCU and in server-managed settings. It reads the key from a managed source on the machine: `managed-settings.json`, the macOS plist, the Windows HKLM registry, or a policy helper. Hana should move the value to HKLM or to `managed-settings.json`.

One further location exists. On a machine that has none of those managed sources, Claude Code v2.1.295 or later also reads the key from user settings, the file `~/.claude/settings.json`.